The connector-directory submission checklist in the `build-mcp-app` skill (part of the `mcp-server-dev` plugin in anthropics/claude-plugins-official) is a table with eight rows, one per area of review. In order, they are auth, tool annotations, tool names, widget layout, theming, external links, helper tools and screenshots. Each row pairs an area with the requirement that a remote MCP app must meet before submission to the Claude connector directory.